**Q: I design management training and I'm curious: has anyone used Hume's EVI with Claude to rehearse tough conversations? How did it go?**

One Hume AI customer did, according to founder Alan Cowen in Anthropic's case study on the company. That customer was using EVI, Hume's voice-to-voice AI platform, for immersive coaching simulations that help managers practice delivering feedback to a defensive direct report. Cowen said the customer found that Claude 3.5 Sonnet, used through EVI, "adapts to complex personality traits throughout a long conversation." He also reported broader feedback: "Our users say that they love Claude 3.5 Sonnet, and find its personality fits really well with EVI."